Summarized thinking is Claude's readable output about its reasoning, and it is useful for debugging the computer use tool. Claude, on supported models such as Claude Opus 5.5, might make mistakes or hallucinate when it outputs specific coordinates for desktop actions, and the summary can help you follow the reasoning and spot potential issues. Models that support the `computer_toolset_20260801` toolset omit thinking text by default, so set `display: "summarized"` on the thinking configuration to receive it.